**When tres-rollup-rules triggers**

The tres-rollup-rules skill in the TRES Finance plugin for Claude Code is written to activate when a user asks about aggregating or consolidating transactions, reducing transaction noise, or rolling up gas fees, staking rewards or micro-transactions. Its trigger phrases include "suggest rollup rules", "too many transactions" and "daily rollup". The skill also instructs Claude not to wait to be asked: when a wallet has too many transactions, high-frequency activity or noisy ledger entries, Claude should proactively suggest rollup rules, which merge repetitive transactions into one entry per interval.